**Posting a report to Zoom Team Chat every day at 9 AM**

A daily 9 AM report corresponds to the cron expression `'0 9 * * *'`, passed to `cron.schedule` together with an async callback. In Zoom's example the callback awaits `getERPReport()` and then calls `sendChatbotMessage(channelJid, accountId, ...)` with the head "Daily ERP Report". The body pairs `{ "type": "fields", "items": report.fields }` with a `"type": "actions"` block holding this button:

```javascript
{ "text": "View Details", "value": "view_report" }
```

The scheduler is the `node-cron` package, and the Zoom plugin's Team Chat samples reference documents the whole arrangement as the scheduled alerts pattern of zoom-erp-chatbot-sample.